**`StreamEventsResult` (MCP Events extension)**

`StreamEventsResult` is the empty final response to an `events/stream` request in the Model Context Protocol Events extension (SEP-3415, created 2026-10-05). It holds only `resultType` and the subscription ID in `_meta`, mirroring `SubscriptionsListenResult`. On Streamable HTTP it is sent only when the server initiates the close, and on stdio it is sent at the server's discretion. Clients MUST NOT depend on receiving it.

```json
{"jsonrpc":"2.0","id":1,"result":{"resultType":"complete","_meta":{"io.modelcontextprotocol/subscriptionId":1}}}
```